A support lead at a software company has two jobs on her list: help get a release out the door, and work out why customers keep stumbling during integration.

Anthropic's examples for the redesigned Claude projects, in beta on Team and Enterprise plans, include both. A project is one conversation in which Claude splits work into parallel threads. In the launch example, the user asks Claude to prepare for a launch, and Claude builds the launch page, writes the support FAQ and drafts the announcement email, each in a separate thread.

For the ticket question, she would upload a ticket export and ask for the 10 most common integration mistakes. Claude writes them up in the project, so later threads can build on the findings. Anthropic says that a project fits any job otherwise split across several chats.